**Questions and answers on sessionless MCP**

These answers describe SEP-2567 (Final, created 2026-03-11), the Model Context Protocol (MCP) proposal that replaces sessions with explicit state handles. The proposal is a historical record of the accepted design, and the current specification governs.

*Did removing the `initialize` handshake also remove sessions?*
No. SEP-2575 removes the `initialize` handshake but explicitly leaves session removal to SEP-2567, which drops sessions along with the `Mcp-Session-Id` header.

*What is a handle on the wire?*
It has no wire-level form of its own. The schema contains no handle type, and there is no `handles/*` method. A handle such as `basket_id` is a string that appears in one tool's result and in another tool's arguments, and the protocol cannot tell it apart from other tool data.

*Is the pattern new?*
It is already the norm among widely deployed remote servers that manage durable resources. In Linear's official remote server, `create_issue` returns an issue id that `get_issue`, `update_issue` and `create_comment` accept. In Notion's, `notion-create-pages` returns a page id that `notion-update-page` and `notion-move-pages` accept.

*Can a tool list differ between two connections because of session state?*
Under SEP-2567 it cannot. `tools/list`, `resources/list` and `prompts/list` are session-independent, with no per-session or per-connection scope.

*Does that mean the lists never change?*
They can still change for other reasons, such as a server deployment or a change in auth. SEP-2549 separately specifies how clients cache lists and invalidate them.